Claude Platform's Rate Limits API both reads and writes. On the read side, it returns the limits configured for an organization and for its workspaces, the same information that the Claude Console shows on its Rate limits page at `platform.claude.com/spending/rate-limits`. On the write side, it sets and clears a workspace's rate limits. Provisioning automation can therefore manage each workspace's limits from code, with no manual edits in the Console. The endpoints are part of the Admin API and require Admin API credentials.